Choosing which Claude model to use, and which prompt to pair with it, can rest on evidence from a small evaluation, or eval, built on your own data. Claude Academy shows how to build one in a 1-hour course made of 4 lessons and 1 quiz. Its title is "Introduction to evals".